**Tech stack in the well-structured prompt example**

The well-structured prompt example in Anthropic's guide "Scaling agentic coding across your organization", which asks Claude Code for a user management REST API, states its tech stack explicitly. The runtime is Node.js v18+ with Express.js, and the database is PostgreSQL with raw SQL queries (no ORM). Authentication uses JWT tokens with refresh token support, validation covers input validation and sanitization, and API testing uses Jest with supertest. Security consists of rate limiting, bcrypt password hashing and CORS, while documentation is an OpenAPI/Swagger specification.